Three tickets reach a university help desk on the same day. One researcher's downloaded Claude add-on installed without fuss, a second saw a warning, and a third can't use hers at all. Joy, the technician, wonders whether something is broken.

Nothing is. The university is on the Claude Enterprise plan with **Skill and plugin security scanning** on, so Claude checks each third-party skill and plugin that users upload or edit for malicious content before it can run. The scan has three outcomes. A skill or plugin that passes installs normally. One that may carry risk stays usable behind a caution banner that the user acknowledges. One with malicious content is blocked and can't be used. Joy can tell the second researcher that the item remains usable after acknowledging the banner, and the third that hers was blocked for malicious content.